An Agent Skill is created by writing a SKILL.md file that contains a name, a description of what the skill does and when to use it, and step-by-step instructions. According to Anthropic, the author then adds any scripts or reference files and installs the folder where the agent can find it. The name and description go in YAML frontmatter, as in Anthropic's minimal example:

```yaml
---
name: brand-style-guidelines
description: Anthropic's official brand colors and typography…
---
```